Priya, a nursing student, typed her university email into the sign-up box at claude.ai, clicked "Continue with email", and then sat looking at the screen, unsure how she was meant to get into her new account.

The way in is sitting in her inbox. When someone creates a Claude account with an email address, Claude sends a login link to that address, and opening the link gives access to the new account. Had Priya chosen "Continue with Google" instead, she would have gotten in by following the Google prompts. Either route leaves her signed in to Claude, and from there she can subscribe to the paid Pro plan for individuals by clicking her initials or name in the lower left corner, choosing "Settings", and going to Billing.